**Q: I'm new to all this. A colleague says she uses ToolUniverse with Claude for her research, and I'd like to try it too. Where do I find it, and do I need to install anything?**

You need the Claude Desktop App, because the ToolUniverse integration is offered there as a desktop extension. The integration depends on Claude's ability to use local connectors through a desktop extension, so the desktop app is the place to set it up. As an individual user, you download the app and install the ToolUniverse extension from inside it. On Team and Enterprise plans, setup for an Organization Owner consists of making the extension available to the organization. After installation, Claude can reach ToolUniverse's 600+ vetted scientific tools.